**Q: For the MCP app progress widget, the server side reports progress by sending a `notifications/progress` notification, yes?**

Correct. The widget-templates reference in the `build-mcp-app` skill, part of the `mcp-server-dev` plugin in the GitHub repository anthropics/claude-plugins-official, says the MCP server emits progress with `extra.sendNotification`, using the method `notifications/progress`. The reference shows the call in shortened form and points to the `apps-sdk-messages.md` file for more:

```
extra.sendNotification({ method: "notifications/progress", ... })
```

This is the server half of the progress (long-running) template. On the widget half, the `app.ontoolresult` handler updates the label and bar when the job completes, and it also receives intermediate updates if the server streams them.